`/clear` isn't enough to end auto mode's approval prompts or denials behind a gateway; Claude Code has to be restarted. On v2.1.337 or later, the full procedure has three steps:

1. Have the gateway pass the server's checks through.
2. Remove `CLAUDE_CODE_AUTO_MODE_SERVER=0` if you set it, and remove `CLAUDE_CODE_DISABLE_EXPERIMENTAL_BETAS=1` if the gateway doesn't need it.
3. Restart Claude Code.